A podcast producer's developer has a bot that joins sessions and needs to get hold of the combined sound of everyone talking, along with its length and sample rate. The Linux bot example in the partner-built Zoom plugin's Video SDK architecture guide, in anthropics/knowledge-work-plugins, shows the sequence inside its delegate, the class that receives SDK callbacks. When `onSessionJoin` fires, it gets the audio helper with `getAudioHelper()`, calls `startAudio()`, and then calls `subscribe()` to enable raw audio callbacks.

```cpp
void onSessionJoin() override {
    IZoomVideoSDKAudioHelper* audio = video_sdk_obj->getAudioHelper();
    audio->startAudio();
    audio->subscribe();  // For raw audio callbacks
}

void onMixedAudioRawDataReceived(AudioRawData* data) override {
    char* buffer = data->GetBuffer();
    unsigned int len = data->GetBufferLen();
    unsigned int sampleRate = data->GetSampleRate();
}
```

Mixed audio arrives in `onMixedAudioRawDataReceived`, where `GetBuffer()`, `GetBufferLen()` and `GetSampleRate()` give the data, its length and its rate.